Three repositories at a travel startup call Claude through the `anthropic` Python SDK, and each declares dependencies differently. The engineer moving them from 0.x to 1.x wonders what to write in each manifest.

The requirement should follow the style that the file already uses:

```text
anthropic>=1,<2            # range
anthropic~=1.0             # compatible release
anthropic==<latest 1.x>    # exact pin
```

In a Poetry project, the compatible-release form is `^1.0`. For an exact pin, she replaces the placeholder with the newest published 1.x, which `pip index versions anthropic` lists.

After the manifest changes, the lockfile (the record of resolved versions) must be regenerated with the project's own tool: `uv lock`, `poetry lock`, `pip-compile` or `pipenv lock`. The environments need Python 3.10 or newer, which 1.x requires.